**What `!fork` leaves in the original thread**

After `!fork` succeeds in Claude Tag (Claude in Slack), Claude replies in the original thread with a link to the new thread. Anyone following the first discussion can use that link to see where the conversation continued. The new thread's opening message links back to the original as well, so the two threads are connected in both directions. `!fork` is the command that continues a public-channel thread's conversation in a new thread, in the same channel or in another public channel.